**Stable releases, but nothing older than 2.1.323**

Suppose you want Claude Code on the stable channel, which is typically about one week old and skips releases with major regressions, and you also want updates never to install a version below 2.1.323. Two entries in `settings.json` cover it:

```json
{
  "autoUpdatesChannel": "stable",
  "minimumVersion": "2.1.323"
}
```

The first key, `autoUpdatesChannel`, selects the channel. The second, `minimumVersion`, supplies the lowest version that background auto-updates and `claude update` will install.